Anthropic's workshop "Claude Code, Level 1: From Ticket to Pull Request" names three audiences. The first is software engineers, tech leads, engineering managers and directors across platform, product, infrastructure and developer experience. The second is engineers who ship in codebases they didn't write. The third is people who are new to Claude Code, or who have only used Claude in chat for coding questions.